**What does "does not match the original refused request" mean?**

*My Claude API retry with a fallback credit token returns this. Is the token dead?*

```text
fallback_credit_token: request body (including render-shaping fields such as tool_choice/thinking) does not match the original refused request
```

Not necessarily. In the fallback credit beta (`fallback-credit-2026-07-01`), this 400 has two possible causes.

First, you appended the refusal's partial response as an assistant message, and it either doesn't match or isn't accepted. Take the assistant message out and send the request again, keeping the token.

Second, something changed from the refused request: a field, a message, or a beta. Put it back as it was, or send the retry without the token.